Form filling decides whether a form guide gets loaded. When a user attaches `order_form.pdf` and asks to have it filled out from what Claude knows about them, a Skills-supported model like `claude-sonnet-4-6` reads `/mnt/skills/pdf/SKILL.md` and follows its pointer to `/mnt/skills/pdf/forms.md`. A request to extract and summarize a PDF's text has no such need, so Claude stops after `pdf-processing/SKILL.md`, skipping that custom Skill's `FORMS.md`. Agent Skills load referenced files only on demand.